The Programs page of the Claude Console, at https://platform.claude.com/settings/programs, tells an organization whether it needs to apply for Anthropic's beta Zero Data Retention offering: a missing entry means an application is needed. Anthropic then has to confirm eligibility, after which someone with the Organization Admin role returns to the same page and accepts the terms. Setup comes last and follows a guide specific to the platform. The entry to look for reads **Enterprise Frontier Safeguards**, the offering also known as EFS.